The `PMS100MI` calls are how the Claude for Manufacturing plugin reads production data from Infor M3. `PMS100MI_SearchMO` and `PMS100MI_Get` return production work orders, which correspond to the `workorder` record in Oracle NetSuite. `PMS100MI_LstOperations` returns operation standards and actuals, with fields such as `SetupTime`, `RunTime`, `UsedLaborSetupTime`, `UsedLaborRunTime` and `ScrappedQuantity`. `PMS100MI_LstMaterials` returns the materials on a work order.